Elena runs a nonprofit's grants team. She asked Claude in Slack for a short summary, a working indicator appeared, and the thread has now been quiet far longer than such a task should take.

For silence well past what the task needs, Claude Tag, the product behind `@Claude` in Slack, offers a reset sent in the thread:

```
@Claude !restart
```

The command archives the current session and starts a fresh one that still reads the thread. Starting a new thread and restating the request also works.

Restarting has a cost: it abandons whatever the session was midway through, with no way to resume it. A silent session may still be working through a long task, so `!restart` is a last resort. Elena should first send `@Claude !status`, which tells her whether Claude is still working without interrupting it.